While building the history loader for a language practice chat, an engineer finds stored assistant turns with blocks that look broken: the type is `thinking`, the text is blank, and only a signature is filled in. Her loader marks them as corrupt and skips them when it rebuilds the conversation for the next Claude API call. These blocks are not corrupt. A thinking block holds Claude's reasoning, and an empty one is still valid as long as it has a signature. Empty blocks are common, since many Claude models default to the `display` value `"omitted"`, which returns a signature and no text. The loader should stop checking for text and send each such block back like any other block, in its original place and with the whole signature intact.